**`environments.work` for self-hosted environments**

`client.beta.environments.work` is the part of the Python and TypeScript SDKs that handles environment work for self-hosted environments in Claude Managed Agents (beta). Its client methods include `poller`, `stats` and `stop`. They are nested one level below the ordinary environment methods such as `environments.create` and `environments.list`, and they apply to the self-hosted case.

```
client.beta.environments.work.poller
client.beta.environments.work.stats
client.beta.environments.work.stop
```